Raúl builds a quiz show for company parties held over Zoom. He wants the special on-screen visuals to switch on when the game begins and switch off when it ends. Which calls turn them on and off?

The partner-built Zoom plugin's in-meeting apps guide, in anthropics/knowledge-work-plugins, answers with a pair of Zoom Apps SDK calls. Layers mode, the immersive mode provided by Zoom's Layers API, starts when the app awaits `runRenderingContext` with the view set to `'immersive'`. It stops when the app awaits `clearRenderingContext`, which takes no arguments in the example. The example lists both names as capabilities in `zoomSdk.config` before making either call.

```javascript
// Start Layers mode
await zoomSdk.runRenderingContext({
  view: 'immersive'
});

// Stop Layers mode
async function exitLayers() {
  await zoomSdk.clearRenderingContext();
}
```